MCP servers, which give a plugin its integration with external services, come in three types in Anthropic's create-cowork-plugin skill. It pairs stdio with local servers, SSE with hosted servers that use OAuth, and HTTP with REST APIs. Choosing the type is one of the Phase 3 design questions that Claude puts to the user. The other two ask which authentication method to use and which tools should be exposed.